**Finding unused skills in Slack channels**

An admin of Claude Tag may want to know which attached skills Claude runs often in Slack channels and which ones it never uses. Claude Code 2.1.311 (October 26, 2026) added a place that answers both questions, together with Usage links in admin settings. That place is the Skills view, found in Claude Tag analytics.